**How to keep building skill with Claude after Claude 101**

Claude 101 is a Claude Academy course on the foundations of working with Claude. These steps turn that foundation into practice.

1. **Keep the four competencies in view.** The course describes AI Fluency as four competencies: Delegation, Description, Discernment, and Diligence.

2. **Pick one recurring task from this week's work.** Drafting an email, summarizing meeting notes, or analyzing a spreadsheet are all suitable. Try the task with Claude and see what happens.

3. **Iterate on the result.** Good results come from refining Claude's first response through conversation, not from accepting it as final. When a reply is generic or strikes the wrong tone, add more specific context and ask again.

4. **Look at the other places Claude works.** The claude.ai app is one option among several. You can also work with Claude through Claude Code, Claude in Chrome, Claude for Microsoft 365, and Claude Tag in Slack.

5. **Take the free course that matches your work.** For development workflows, the course is "Claude Code in Action." For multi-step work, "Introduction to Claude Cowork" explains Claude Cowork, which is Claude's desktop companion for that kind of task. Claude 101 also points to "AI Capabilities and Limitations," a free introductory course on what AI can and can't do.